**Sending events to a Managed Agents session on Amazon Bedrock (beta)**

An application gives input to a Managed Agents session on Amazon Bedrock by posting events to it. The beta Send Events endpoint is `POST /anthropic/v1/sessions/{session_id}/events`. The `session_id` path parameter names the session, and the `anthropic-version` and `anthropic-beta` headers are both optional. The body holds an `events` array of up to 1000 entries, which the service applies in the order given.

Six kinds of event can go in that array:

1. A user message.
2. A user interrupt, which pauses the agent.
3. A tool confirmation, which confirms or denies a tool execution request.
4. A custom tool result, which supplies the outcome of a custom tool execution.
5. A system message.
6. An MCP elicitation response, which answers an `agent.mcp_elicitation` event.

Order matters most for the system message. It carries privileged context that applies to the turn it accompanies and to every turn afterward. The top-level system prompt is not replaced: the content is appended to the session's system context as a `role: "system"` turn. One request may contain no more than one system message, placed last in the array and directly after the `user.message`, `user.tool_result` or `user.custom_tool_result` that it goes with. Only models that accept mid-conversation system messages support it.

Sending events also affects the session's sandbox. If none is running, the request attempts to start one, and the single exception is a request made up entirely of `user.interrupt` events. For a session with neither an S3 resource nor an S3 skills folder, the request can wait for the sandbox, and it can fail when the sandbox does not start.